The Synthflow plugin for Claude gives access to the main working parts of the Synthflow AI voice-agent platform. From Claude, a user can create voice assistants and configure them. The plugin also covers management of phone numbers, calls, knowledge bases and actions. Finally, it lets the user run agent simulations. All of this goes through Synthflow's hosted MCP (Model Context Protocol) server.